**Can my UI assume a thinking block always opens the Claude stream?**

*Q: I'm designing a chat panel with a "reasoning" box on top. Since every Claude API request I send has `thinking={"type": "adaptive", "display": "summarized"}`, I figured block one is always thinking and hard-coded it that way.*

A: Drop that assumption. When you stream thinking summaries, the thinking block is optional. Claude can skip thinking, and the stream then begins directly with a text block holding the answer. Code that treats the first block as reasoning would put the answer in the wrong box. Check `event.content_block.type` on each `content_block_start` event instead, and open the reasoning box only when the type is `thinking`. Route `thinking_delta` content to that box and `text_delta` content to the answer area.